**Q: What should a successful reply from a Claude Desktop bootstrap server look like? Can I invent my own key names?**

A bootstrap server is the endpoint you host to give each user their Claude Desktop configuration. On success it returns `200 OK` with `Content-Type: application/json` and a JSON object whose keys are a subset of the published response schema. Use the exact managed-configuration key names. Invented names do nothing, because the app ignores keys it doesn't recognize.

Two cases need care. For a device running a version before Claude Desktop 19.28495.0, return the earlier name of any key that has one. And an invalid value on a recognized key is not always harmless: it can turn a restriction on. For example, an invalid `isLocalDevMcpEnabled` counts as `false`.